**Q: What do people mean by "compaction" for Claude agents?**

Compaction is a strategy for managing context in long-running conversations. When a conversation nears the context window limit, its contents are summarized and the conversation is reinitiated with that summary in place of the earlier messages. The aim is a high-fidelity distillation of what was in the window, so that the agent can continue working with minimal performance degradation. It is a summary, though, so exact wording from earlier turns won't carry over. Anthropic's API offers a first-party implementation, and Claude Code uses compaction for long conversations.